Finding out whether a regex actually matches a given string takes one shell command that imports Python's `re` module and prints the result of `re.search`:

```bash
python3 -c "import re; print(re.search(r'pattern', 'test text'))"
```

After the rule's own regex and a sample string are put in place of the two placeholders, the printed output shows whether a match was found. Anthropic's hookify plugin for Claude Code recommends this test in its `/hookify` command file for a rule that fails to trigger after creation.